**Our team lives in Google Docs and Sheets. I assumed Claude for M365 was the general "office suite" add-in, so that's the one we install, right?**

No. Claude for M365 is a set of add-ins for Microsoft 365, and it covers four Microsoft apps: Excel, PowerPoint, Word, and Outlook. Using Claude in Google Docs, Google Sheets, and Google Slides is handled separately from it. For your team, the place to start is the Claude support article titled "Use Claude in Google Docs, Sheets, and Slides", at https://support.claude.com/en/articles/16951679. Claude for M365 is the right choice for colleagues who work in the Microsoft apps.